**The high-resolution tier and a 1075×1520 scan**

The high-resolution tier of Claude models has a visual token budget of 4,784, where a visual token corresponds to a 28×28 pixel patch. A 1075×1520 scan costs 2,145 tokens, which fits, so a model on this tier does not resize it. The coordinates it returns map directly onto the original scan with no conversion. On the standard tier, whose budget is 1,568 tokens, the identical scan would be resized before Claude processes it.